**Which boto3 client: STS or IAM?**

*Automating account setup for Claude Workload Identity Federation in Python. The tokens come from STS, so I went looking on the STS client for an enable call. Wrong place?*

Yes, both account-level calls live on the IAM client. One switches on outbound web identity federation, which is off by default. The other retrieves the account's STS issuer URL, the value you register as the Claude federation issuer:

```python
import boto3

iam = boto3.client('iam')
iam.enable_outbound_web_identity_federation()
print(iam.get_outbound_web_identity_federation_info())
```

These match what the AWS console offers under **IAM > Account settings**: the enable switch and the **Get Token Issuer URL** field. The STS client comes in later, when the workload calls `GetWebIdentityToken`.